Sharing one options object among several cloud platform clients for Claude can fail after a move to the v1 TypeScript SDKs. If it contains a credential option that a client doesn't authenticate with, that client throws an `AnthropicError`. This covers `AnthropicVertex` and the AWS, Bedrock and Foundry clients, and it matches what `AnthropicGoogleCloud` did before. Each constructor's doc comment lists the rejected options, so check it and pass only the credentials of that platform.